An astronomy club's app has Claude explain what is visible in tonight's sky. To score test answers, the developer asked another model call to rate each one and planned to accept the ratings unread.

This setup is a model judge, or LLM grader. The `/claude-api build-eval` workflow regards such graders as convenient and usually reasonable, and lists over-trusting them as a failure mode, because they can be gamed and can fixate on surface features.

Two safeguards apply. First, the eval's owner looks at graded examples before the rubric (the written scoring criteria) is locked in. Second, a programmatic check is preferred wherever one exists. Whether an answer names the expected planet can be tested in code, which leaves the judge with qualities such as clarity. The club's organizer reviews a sample of those grades before approving the rubric.